**How to find your way around the Text-to-SQL with Claude guide**

Text-to-SQL means turning a request written in natural language into a SQL query. Anthropic's claude-cookbooks GitHub repository covers the task in a guide called Text-to-SQL with Claude, kept in the `capabilities/text_to_sql` folder. The guide teaches how to generate complex SQL queries using three methods: prompting techniques, self-improvement, and retrieval-augmented generation (RAG), an approach that supplies Claude with domain-specific knowledge.

The folder is laid out as follows:

```
capabilities/text_to_sql/
  README.md
  guide.ipynb
  data/
  evaluation/
    README.md
```

1. **Open the tutorial.** `guide.ipynb` is the main tutorial notebook, so it is the file to read to learn the method itself.
2. **Locate the data.** The `data/` folder holds data files that serve two purposes: examples and testing.
3. **Read the evaluation instructions.** The top-level README does not give the evaluation steps itself. It points to a second file, `evaluation/README.md`, for those instructions.
4. **Turn to the evaluation scripts.** They sit in the `evaluation/` folder and use a tool called Promptfoo.

Because the guide has two files named `README.md`, the path matters. The one at `capabilities/text_to_sql/README.md` states what the guide teaches and lists its contents, while the one inside `evaluation/` holds the evaluation instructions.